**Sending a message to Claude and reading the reply in Python**

To say something to Claude from a Python program and print the answer, supply three things: the model to use, the messages to send and a `max_tokens` value.

```python
from anthropic import Anthropic

client = Anthropic()

message = client.messages.create(
    max_tokens=1024,
    messages=[
        {
            "role": "user",
            "content": "Hello, Claude",
        }
    ],
    model="claude-opus-5-6",
)
print(message.content)
```

The reply from `claude-opus-5-6` is found in `message.content`. The method that takes these three arguments is `client.messages.create()`, part of the Anthropic SDK for Python.